# Questions and answers: the self-hosted runner in Claude Code 2.1.337

These answers cover what version 2.1.337 of Claude Code, Anthropic's agentic coding tool, changed for people who operate a self-hosted runner.

**What happens to a session that is re-opened but has no work?**
The runner releases a session re-opened with nothing to run at `--release-idle-session-min`, if that is sooner.

**Can an operator see how many of these sessions exist?**
Yes. A metric named `ready_idle_sessions` counts them.

**Does the runner pass anything about its host to Anthropic?**
It reports three situations to Anthropic's service as of this release. The first is a host that asks for another model provider. The second is a host whose default is plan mode or accept edits mode. The third is a host whose managed settings ban auto mode.

**What does a user learn when auto mode's safety check fails to go through?**
Auto mode relies on a safety check of Claude's actions. If that check is refused or may be blocked, Claude or the session's error now states the problem and identifies who can fix it. The improvement applies to self-hosted runners, and equally to gateways and cloud providers.

**Did auto mode change in any other way that users will notice?**
It now interprets a short answer, for example "yes", alongside the question Claude asked in a wider set of sessions. That set includes Remote Control sessions and Team and Enterprise cloud sessions.